Two of the tests that a new Claude model faces at the finance AI company Hebbia mirror real knowledge work in finance. In the first, the model answers questions over financial documents and finds citations. In the second, it performs open-ended analysis across multiple sources inside Hebbia's agent system, equipped with the same tools as Hebbia's chat product. Both belong to a larger battery that makes up Hebbia's benchmark, which applied AI researcher Joe Renner was running as of July 2026.